**Comparison: `fund-summarizer` and `fund-comparison` in the Morningstar Plugin**

The Morningstar plugin, available from the Claude plugin marketplace on claude.com, supports financial analysis with Morningstar's proprietary data and research, which it reaches through the Morningstar MCP server. Among its skills, the named capabilities that each handle one kind of request, `fund-summarizer` and `fund-comparison` both apply to funds and to ETFs (exchange-traded funds). They answer different questions.

| | `fund-summarizer` | `fund-comparison` |
|---|---|---|
| Task | Summarizing | Comparing |
| Number of funds | A fund or ETF | Exactly 2 funds or ETFs |
| Described content or method | Morningstar ratings, returns, risk, holdings, fees and caveats | A structural-first Morningstar analysis |

The marketplace listing describes `fund-summarizer` by what a summary covers. Six items are named: ratings from Morningstar, returns, risk, holdings, fees and caveats. A user who wants an account of one fund or ETF across those items is making a summarizing request.

The listing describes `fund-comparison` by the order of its work. A Markdown structural snapshot comes first. Targeted follow-up analysis is supported after that, and the skill can also generate self-contained HTML output. The count is fixed at exactly 2, so a user who has a pair of funds or ETFs to set against each other is making a comparison request.